**Annotated request fragment: thinking settings on Claude Sonnet 5.6**

This JSON fragment belongs to a streaming Claude API request that also sends the `thinking-display-titles-2026-12-01` beta header.

```json
{
  "model": "claude-sonnet-5-6",
  "thinking": { "display": "titles" }
}
```

**The model ID.** `claude-sonnet-5-6` selects Claude Sonnet 5.6, which Anthropic released on December 21, 2026, for well-scoped coding, agent, and enterprise workloads. It launched at $2 USD per MTok (million tokens) of input and $10 USD per MTok of output.

**The `display` value.** `"titles"` asks for thinking titles: short status lines that tell users what Claude is working on while it thinks. They take the place of the thinking summary. The feature entered beta on December 21, 2026, on Claude 4 and later models, and it calls for the setting, the beta header and a streaming request. It is relevant here because Claude Sonnet 5.6 delivers thinking summaries after the reasoning ends, so an interface that showed them live needs another progress indicator.

**What the fragment omits on purpose.** Nothing in it turns thinking off. Thinking is always on for Claude Sonnet 5.6, and Claude Sonnet 5.5 code that disables it can break.

**What the fragment leaves to the default.** It names no effort level, so Claude Sonnet 5.6 uses `medium`. Claude Sonnet 5.5 defaulted to `high`. An application that relied on `high` should test several levels and set one explicitly.

**What the fragment can't show.** The code around the request matters as well. If it edits a conversation's system prompt, tools, or earlier messages, it can break on Claude Sonnet 5.6. Anthropic supplied a Claude Sonnet 5.6 migration checklist to complete before switching.